**Automatic paging in the SDKs and the CLI (Plugins API)**

List iterators in the Anthropic SDKs, with PHP as the one exception, keep requesting pages from Plugins API list endpoints while the `next_page` cursor is set. The CLI does the same unless it runs with `--format raw`. This covers the short or empty pages that List plugins can return mid-list for a Claude Enterprise organization. In PHP and cURL, you request every page yourself and pass its `next_page` as `page`.